**Question:** Okay, so Claude has picked a tool and told my app which inputs to use. I'm writing my own MCP client class in Python, and I'm not sure how to get the server to actually run the thing. What goes in that method?

**Answer:** Pass the tool's name and the input parameters that Claude provided to `call_tool` on the client session, the Model Context Protocol (MCP) Python SDK's connection to the server. The custom client class in the Claude Academy course on Claude with Google Cloud's Vertex AI reaches the session through `self.session()`:

```python
async def call_tool(
    self, tool_name: str, tool_input: dict
) -> types.CallToolResult | None:
    return await self.session().call_tool(tool_name, tool_input)
```

Here `tool_name` is a string and `tool_input` is a dictionary. The MCP server executes the tool, and the method returns the result, annotated as `types.CallToolResult | None`.